A consultant has just had Claude add three quarters to a client's revenue model. He will hand the file back on Friday, and he expects someone to ask months later which numbers were his and which were there before.

The follow-up that fits is a changelog, requested in the same conversation with Claude. Wording along these lines covers it:

"Can you create a summary of every change made to this file? List what was added, what formulas were extended, and what assumptions I should call out as new."

Recording modifications this way after extending or altering a model has two benefits. Future handoffs are cleaner, and the consultant is protected if questions about the changes come up later.